**A quick mental model for direct versus scripted calls**

*Is there a back-of-the-envelope ratio for how many tokens I burn calling tools one by one compared with letting Claude's code do it?*

A rough illustration: making 10 tool calls directly takes about 10 times the tokens of making those 10 calls programmatically and returning a summary. Programmatic tool calling is the Claude API feature where Claude's script in the code execution container invokes your tools. The gap exists because the individual results stay out of Claude's context and only the script's final output goes in. Treat the ratio as an example and not a guarantee, since actual savings vary with the shape of the workload.